Late on a Friday, a backend developer named Wen looks over the review of a fix for one bug. The review mentions a different, older flaw in nearby code that has nothing to do with that bug. Wen asks whether the older flaw counts against the fix.

Under the patch review brief of the Claude Security plugin for Claude Code, it does not. The brief states: "A pre-existing weakness unrelated to this finding is a matter for a scan, not an objection to this patch." A finding is the vulnerability the patch addresses, and a scan is the plugin's hunt for vulnerabilities across the codebase.

Both conditions matter: the weakness was there before the change, and it is unrelated to the finding. The review asks only about paths the change opens and the finding's exploit being reachable another way. The older flaw is still reported, with the kind `set_aside`.